In the Model Context Protocol (MCP), the MCP Client is the developer's server, the side that connects to MCP Servers. One client can connect to more than one MCP Server, and each of those servers holds tools, prompts and resources and calls an outside service. The developer's server also exchanges messages with Claude, so it communicates in both directions with Claude and with the MCP Servers.